An architecture firm's office manager is weighing two moods for a lobby piece: one heavy and bold, the other letting hues carry the meaning. She'd like reference points for each.

Two of the example philosophies, or aesthetic movements, in the canvas-design skill from Anthropic's anthropics/skills repository match them. "Concrete Poetry" is communication through monumental form and bold geometry. Its visual expression includes massive color blocks, sculptural typography with huge single words and tiny labels, and Brutalist spatial divisions, summed up as "Polish poster energy meets Le Corbusier." "Chromatic Language" treats color as the primary information system. Color zones create meaning with geometric precision, typography is limited to small sans-serif labels, and the reference given is "Josef Albers' interaction meets data visualization." In the first, visual weight and spatial tension express the ideas. In the second, words only anchor what color already shows.